`INPUT_PER_MTOK`, `CACHE_READ_PER_MTOK` and `OUTPUT_PER_MTOK` are the three constants in this Python cost calculation, holding Claude Opus 5.5's list prices per million tokens. Cache writes need no constant of their own, since they are multiples of the input price. Replace all three values to cost another model.

```python
import anthropic

INPUT_PER_MTOK = 4.00  # Claude Opus 5.5
CACHE_READ_PER_MTOK = 0.20
OUTPUT_PER_MTOK = 20.00

client = anthropic.Anthropic()
response = client.messages.create(
    model="claude-opus-5-5",
    max_tokens=1024,
    messages=[{"role": "user", "content": "Name three sorting algorithms."}],
)
usage = response.usage
cache_writes = usage.cache_creation
writes_1h = cache_writes.ephemeral_1h_input_tokens if cache_writes else 0
writes_5m = cache_writes.ephemeral_5m_input_tokens if cache_writes else 0
cost = (
    usage.input_tokens * INPUT_PER_MTOK
    + writes_1h * INPUT_PER_MTOK * 2.0
    + writes_5m * INPUT_PER_MTOK * 1.25
    + (usage.cache_read_input_tokens or 0) * CACHE_READ_PER_MTOK
    + usage.output_tokens * OUTPUT_PER_MTOK
) / 1_000_000
print(f"Request cost: ${cost:.6f}")
```